# The `rate_limits` object in Claude Code status line data

Claude Code's status line is a customizable bar that runs a script of your choosing. Claude Code hands the script a JSON description of the session on stdin and shows what the script prints. One part of that JSON, the `rate_limits` object, lets the bar report either how much of a claude.ai subscription's rate limits has been consumed or how much has been spent against a Claude apps gateway spend limit.

## Two windows for subscribers

A claude.ai subscriber's `rate_limits` object can hold two windows. The `five_hour` window is a rolling one, and the `seven_day` window is weekly. Both have the same fields:

| Field | Meaning |
|---|---|
| `used_percentage` | Share of the window used, on a scale from 0 to 100 |
| `resets_at` | Time at which the window resets, in Unix epoch seconds |

A script therefore reads weekly usage at `rate_limits.seven_day.used_percentage` and the rolling window's reset time at `rate_limits.five_hour.resets_at`. The reset value is counted in seconds, while `cost.total_duration_ms` in the same JSON is counted in milliseconds.

## When the object exists

Two conditions govern whether `rate_limits` appears. First, the user must be a claude.ai Pro, Max, or Ultra subscriber, or must be working behind a Claude apps gateway with spend limits. Second, the session must have received its first API response. A Max subscriber who has just started a session has no `rate_limits` data yet, so a script should treat the object and its fields as optional and print something sensible without them.